**Marked complete, but the work isn't finished**

A support ticket reaches Ravi, who builds software for an events company: the app showed a green "complete" badge, but the seating report was half-written. His code flips the badge whenever the Claude assistant goes quiet.

Ravi's app uses a managed agent on Claude Platform, an agent loop run by Anthropic. Its `session.status_idle` event only means that the agent has stopped and is waiting for input. The reason is in `event.stop_reason.type`. A value of `end_turn` means the agent finished its turn or his app interrupted it; `requires_action` means a tool call needs an answer from his app.

In the Python SDK, inside the `with` block of the open event stream:

```python
for event in stream:
    if event.type == "session.status_idle":
        if event.stop_reason.type == "end_turn":
            print("Turn finished or interrupted")
            break
        elif event.stop_reason.type == "requires_action":
            print("A tool call is waiting for an answer")
```

Since `end_turn` also covers interruptions, Ravi accounts for those before showing the badge.